`left_click`, `type`, `screenshot` and the other member tools of Claude's computer use toolset (`computer_toolset_20260801`) describe actions abstractly, in the manner of "move mouse" or "take screenshot." A call such as this one changes nothing by itself:

```json
{
  "type": "tool_use",
  "id": "toolu_01Ppr3sZ3TnE9m6VUu4RyH2K",
  "name": "type",
  "toolset_name": "computer",
  "input": { "text": "pictures of cats" }
}
```

The sandbox therefore needs tool implementations: integration code that translates each request into an actual operation in the virtual environment, which here means entering the text.